**Q: So the age cutoffs in Brand Voice's discover-brand skill kick in late, and old files still get picked up by the initial search?**

Yes. Tribe AI's Brand Voice plugin applies its hard recency cutoffs at the deep-fetch stage, which is Phase 3 of the discover-brand skill. During broad discovery (Phase 1) and triage (Phase 2), all sources are still collected, whatever their age. What the cutoffs filter is the set of items that get fully retrieved and analyzed. They work in addition to soft recency scoring, and their stated purpose is to prevent stale content from polluting discovery. An old playbook can thus be found and triaged without being read in full.